A sports-recap service stores each unfinished Claude turn in a database, reloads it, and sends it back with its token. The follow-up fails with a 400 error, although the content looks the same to the developer. The storage layer, it turns out, reorders JSON keys.

The service uses Resumable Messages, a Claude Platform beta (header `resumption-2026-10-08`), and `error.details.error_code` reads `resumption_request_changed`. This `invalid_request_error` means that something in the request differs from what the resumption token allows: a field, a beta header, the user profile, or a block. A change in key order can count as a difference. The same code appears when `max_tokens` is too low.

To fix it, the developer corrects the request and sends it with the same token. Here that means preserving key order through storage, and checking the other causes if the error remains.